**Q: I found `REVIEW-RUN-EXIT: 99` in my reviewer log this morning. Did the review crash? Also, what provides `flock` on a Mac?**

Nothing crashed; that invocation was skipped. The Claude Cookbook's cron entry for `scheduled_review.py`, its Python Claude Agent SDK reviewer, wraps the script like this:

```bash
flock -n -E 99 .review.lock .venv/bin/python scheduled_review.py /path/to/your/repo
```

`flock -n` skips an invocation while the previous one still holds the lock, and `-E 99` gives the skip its own exit code so it isn't mistaken for a failure. A single skip is normal overlap. Repeated skips tell you that runs are outlasting the schedule.

On Linux hosts `flock` comes from util-linux. macOS has no `flock` by default, and Homebrew's `flock` formula provides one.